`googleauth` (a Ruby gem) and `google/auth` (a Composer package) are installed together with the Anthropic SDK when you target Claude Models on Google Cloud (Anthropic managed).

Ruby, for `Anthropic::GoogleCloudClient`:

```bash
gem install anthropic googleauth
```

PHP, for `Anthropic\GoogleCloud\Client`:

```bash
composer require anthropic-ai/sdk google/auth
```

Both classes are the SDK client for this offering, which is in beta. The client resolves your Google credentials and builds the base URL from project, location and workspace ID.